Hannah manages hiring for a restaurant group, and applicants email their CVs as attached files. She wants to know whether an AI agent could read what is inside those files as well as the message body. With AgentMail, a Claude marketplace connector that gives agents their own email inboxes, attachments are one of the capabilities exposed over MCP. The connector retrieves attachments by ID, and its tool for this is `get_attachment`. It also provides text extraction for two formats, PDF and DOCX. So when a CV arrives in the agent's AgentMail inbox as a PDF or a DOCX document, the agent can fetch it by its ID and get the text out. Those two formats are the ones named for text extraction.